**Checklist for sending model calls to a different provider**

To move a self-hosted Claude Managed Agents server onto another inference provider, work through this list in order:

1. Add the new provider's `inference:` block to the server's settings file.
2. Hand the server that provider's credential.
3. Restart your servers.
4. Check the provider.

Step 3 has a catch on Docker Compose. Edits made to `docker-compose.yml` or `.env` in step 2 aren't reread by a restart, so in that situation run `docker compose up -d` in its place.